**What actually is Claude Cowork? I keep seeing the name and can't tell how it differs from just chatting.**

Claude Cowork is Anthropic's product for handing whole tasks to Claude and steering them from anywhere. You give it a goal, and it works directly inside the folders and tools that you have chosen, then delivers finished work for you to review. The practical difference from a chat window is where the work happens. You don't need to copy answers out of a conversation or paste them into your files, because Cowork runs the task in those files and tools itself. Your part is to set the goal, redirect the work if needed, and check the result.